**`session.error` arrived. Run is dead, yes?**

No. In Claude Managed Agents (beta), a thread's stream gets `session.error` when something that the session depends on fails, such as the model, an MCP server, credentials, or billing. That event doesn't by itself end a workflow run, which is the execution of a program that the agent wrote to run other agents.

Two things have to happen before such a failure ends the run: it makes one of the run's threads fail, and the workflow lets that thread's failure end the run. In that case the run ends with `program_error`. Keep treating the run as open until its `workflow_run.status_ended` event arrives, and read `result` there to learn how it ended.